The project fix for the Claude Enterprise Analytics API was announced on November 23, 2026 and scheduled to go live on November 24, 2026. It addressed messages in project chats that were being left out, such as those sent after a chat moves into a Cowork cloud session. Most of them were to be counted in Get Chat Project Usage and in List User Activity when filtered by `project_id`. It applied to data for November 20, 2026 (UTC) and later, with earlier days not recounted.